Out of 200 tests, 150 pass, 25 fail and 25 have not been started. A Claude agent on a multi-session task can record that overview with the keys `"total": 200`, `"passing": 150`, `"failing": 25` and `"not_started": 25`. Detail on individual tests is stored alongside, one object per test holding an identifier, a name and a status:

```json
{ "id": 3, "name": "api_endpoints", "status": "not_started" }
```

The counts and the entries together make up the example `tests.json` file that Anthropic gives for state tracking.